The HTML report at `.claude/hillclimb/<flow>/report.html` is what the claude-api skill's `/claude-api build-eval` workflow hands over after building an eval for a Claude-powered app. `<flow>` stands for the name of the flow being evaluated. The report carries the per-case detail, and each row links to the transcript of that case. A raw `results.jsonl` file exists as well, but it is an implementation detail. The handover consists of the report's path and a one-line headline such as "baseline scores X on N cases".